# Reference: The Tools of the Website Auditor Plugin

The Website Auditor plugin on the Claude marketplace exposes 14 tools. The plugin exists to show whether ChatGPT, Perplexity, Claude and Gemini recommend a website, and to audit that website technically. Its listing names the tools in this order:

1. `get_sample_audit`
2. `get_ai_visibility`
3. `run_audit`
4. `get_changes`
5. `compare_competitors`
6. `track_site`
7. `untrack_site`
8. `list_tracked_sites`
9. `get_monitoring_status`
10. `get_benchmark`
11. `get_recommendations`
12. `generate_schema`
13. `get_report`
14. `check_upgrade_status`

The listing's description explains two of them by name, the first and the last. `get_sample_audit` returns a complete sample report, shaped exactly as a real audit is, and it can be used with no API key. `check_upgrade_status` tells a user their standing when given any valid key.

For the plugin as a whole, the stated outputs are an AI-visibility score, what changed over time, competitor comparisons and specific fixes. The score concerns how a site shows up in AI assistants. The plugin both checks and monitors that visibility, and it does so alongside a standard technical audit of SEO, security headers, broken links and performance.